One change per round, proposed by a fresh analyzer that has read the transcripts of the train cases, then a rerun of the whole eval set and a posted status table: this is a sample rhythm for iteratively tuning a Claude-powered app on a fixed eval. A limit such as a maximum of 8 rounds bounds it. Writing that rhythm down gives the approach paragraph, the part of a hill-climbing plan that the app owner approves before files are edited.